A response that fails to be written to the connection does not cost a sandbox pod its CMA work item: the item is held for the next attempt, because collection is counted only after a completed write. Repeat requests from that pod keep returning the identical item for as long as it stays open, which lasts until the worker has exited or the pod has disappeared. This retry behavior belongs to the `GET /work-item` route of `cma-dispatcher`, in anthropics/anthropic-cli.